**Q: Under Claude's Enterprise Frontier Safeguards, Anthropic staff still read flagged conversations, don't they? And who holds the data?**

They don't. Enterprise Frontier Safeguards is a Messages API feature that provides Zero Data Retention (ZDR) for eligible organizations using Claude's most capable models. Under it, Anthropic Human Review is always off. Automated safety monitoring still finds flagged cases, and your own team is the one that reviews them.

As for the data, the encrypted copies of your prompts and responses are called Sealed Safety Data, and they are written to storage that your organization owns.